Homeowners who add a solar-panel monitor's connector in Claude first fill in a small form to pick their region. The product team would like first-time visitors to register with Claude at that same moment and asks what has to change.

Sign-up from a connector, part of the beta for signing in with Claude, sets these conditions among its prerequisites:

- The connector is remote.
- Its listing has **Authentication requirement** set to **Always required**.
- Claude shows no form before the connector connects. A region picker counts as a form, and so does a field for a server URL.

The solar monitor's connector is remote, so the team checks the listing's authentication setting and removes the region picker. As a Beta Service, the feature can change its endpoints, parameters and behavior, and it might not be suitable for production use.